**Picking up changes to an MCP server's tool list**

A connected MCP (Model Context Protocol) server can be asked again for its tools so that any changes are applied to the session. Three conditions must hold in the TypeScript Agent SDK: Claude Code is v2.1.211 or later, the session has one or more MCP servers, and the `env` option sets `CLAUDE_CODE_ENABLE_REFRESH_MCP_TOOLS=1`. Claude Code then registers the `RefreshMcpTools` tool. An empty input covers every connected server, while naming one in `server` limits the refresh to it:

```json
{ "server": "<server name>" }
```